**Replacing the session Claude uses outside threads in Claude Tag**

When the trouble is with how Claude behaves at a channel's top level, the session to replace is the one that belongs to the channel. Its replacement continues from the point the old session had reached. Some channels have no such session, and in those nothing gets restarted; a note visible to you alone explains that. The action is triggered by posting `@Claude !restart` at the top level of the channel. Sent in a thread, the same Claude Tag command replaces that thread's session instead.